A digital agency runs a separate Slack channel for each of its twelve clients, and each client has its own repositories. The agency's IT lead has blocked out an afternoon, expecting to repeat a GitHub connection twelve times to keep the projects apart.

Claude Tag splits the job into two parts, and the connection happens only once. GitHub is linked a single time for the whole Claude organization, at **Organization settings > Git providers**. After that, an admin chooses which repositories Claude can use in each workspace and channel, in Claude Tag admin settings at **Organization settings > Claude Tag**. The IT lead links GitHub once, then gives the channel for a bakery client the bakery's repositories, the channel for a gym client the gym's repositories, and so on.